**`query()` with a `/<name>` prompt in the Python Claude Agent SDK**

In the `claude_agent_sdk` package, `query()` dispatches a skill directly when `prompt` is a slash plus the skill's name. A skill is a capability stored as a `SKILL.md` file. Iterate the call with `async for`, and read `message.result` once the message is a `ResultMessage` whose `subtype` equals `"success"`.

```python
import asyncio
from claude_agent_sdk import query, ClaudeAgentOptions, ResultMessage


async def main():
    async for message in query(
        prompt="/security-check", options=ClaudeAgentOptions(max_turns=10)
    ):
        if isinstance(message, ResultMessage) and message.subtype == "success":
            print(message.result)


asyncio.run(main())
```